**The `workspaces` block in `anthropic_telemetry_destinations`**

`workspaces` is a read-only block on each item of the `anthropic_telemetry_destinations` data source in the Anthropic Terraform provider. It says which of the organization's workspaces a telemetry destination covers. The block has three nested attributes, named `all`, `exclude` and `include`, and each of them is read-only as well.

```
items.workspaces.all
items.workspaces.exclude
items.workspaces.include
```